**An identity provider behind a proxy that rewrites the issuer host**

Normally the Claude apps gateway works out where the OpenID Connect discovery document lives from `oidc.issuer`. When the identity provider sits behind a proxy that rewrites the issuer host, the gateway can skip that derivation and load the document from an address you state outright. The one constraint on that address is that `/.well-known/` has to appear in its path. Put it in `gateway.yaml` as `oidc.discovery_url`.